**Preparing for a GitHub connector with no client ID**

Two things must be in place before Claude Desktop on 3P (third-party) can use a GitHub entry written without `clientId` in `managedMcpServers`. The app needs updating first, because an older version discards that kind of entry. Each person also needs a GitHub CLI sign-in for Claude to use, which they create by running `gh auth login`, with `--hostname` added for a GitHub Enterprise Server instance.